**Questions and answers about Tribe AI's Brand Voice plugin**

**What problem is Brand Voice meant to solve?**
The README of this Claude Cowork plugin argues that a company's distinctive brand knowledge is seldom kept somewhere useful. It sits in old decks, in outdated Confluence pages and in the instincts of a few long-serving senior people. The README says that this is what gets lost when new hires write content in their first week and sales reps use AI to generate outreach.

**What does the plugin do about it?**
By the README's description, it turns scattered brand materials into enforceable AI guardrails. It learns how the company actually communicates by searching Confluence, Google Drive, Box, SharePoint, Slack, Gong and Granola. From what it finds, it creates LLM-ready brand guidelines, and it validates AI-generated content against them.

**Which commands does it have?**
There are three, one per feature. Brand Discovery runs with `/brand-voice:discover-brand`, Guideline Generation with `/brand-voice:generate-guidelines`, and Brand Voice Enforcement with `/brand-voice:enforce-voice`.

**What do the guidelines contain?**
They contain voice pillars, tone parameters, terminology standards and a "We Are / We Are Not" framework. The framework gives Claude a clear operating boundary, and the terminology standards are drawn from real company language, not aspirational copy.

**Can the user choose the inputs for the guidelines?**
Yes. The command can be run alone, or the inputs can be named after it:

```
/brand-voice:generate-guidelines
/brand-voice:generate-guidelines from the discovery report and these 3 PDFs
```